For HIPAA readiness, the Claude Platform feature that persists information between sessions in files under `/memories` has the status Eligible. No further detail or restriction accompanies that HIPAA entry in the feature's data handling information. This feature is the memory tool, a client-side tool used through the Messages API, where Claude requests file operations and the application performs them.